Two dates disagree on an in-house attorney's desk. The calendar from CT Corp, the service her company uses for its state filings, shows one due date for a subsidiary, and the tracker Claude maintains shows another. She needs to know which one governs.

CT Corp's calendar does. The tracker comes from the entity-compliance skill in the corporate-legal plugin of Anthropic's anthropics/claude-for-legal repository. The skill states that for anyone using CT Corp, National Registered Agents or another registered agent service, the agent's compliance calendar is authoritative for their specific entities. The tracker exists to organize and surface the agent's data, not to replace it. One reason for the ranking is that the skill's own reference deadlines reflect publicly available requirements as of its build date, and state requirements and due dates can change.